**I figured our Claude Enterprise IP allowlist covered everything with Claude in the name. Then someone used Claude Design from home. Bug?**

That is expected. Claude Design is one of three products the Enterprise allowlist (beta) doesn't cover, along with Claude in Slack and Claude Academy. Artifacts that a user shared outside the organization are exempt too. Users outside the list do lose access to your organization in Claude in a browser, the desktop apps, the mobile apps, Claude in Chrome, the Office add-ins, Cowork, and Remote Tools, and in Claude Code when they sign in with their Claude account. Connectors and the remaining artifacts in those apps are blocked along with them.